**Where else does old-model wording hide?**

*Our Claude agent has a short prompt but lots of tools and several skills, mostly written a few model versions ago.*

Check the tool descriptions and the skills. The stale patterns that build up in prompts written for older Claude models tend to show up in both, so they are worth auditing too. Scan for over-specific instructions such as "verify twice," "be maximally thorough," mandatory step-by-step procedures, and hand-rolled reasoning scratchpads, and for rules that contradict each other. Anthropic's support-desk evaluation of prompts on Claude Opus 5 shows why: over-obeyed instructions cost money, while text that no longer fit the model, such as contradictory rules, cost accuracy.